**Why is `thinking_mismatch_allowed` in my Claude Haiku 5.5 response when the request has thinking disabled?**

The entry is about thinking blocks already in your `messages`, not new ones. Setting `thinking: {"type": "disabled"}` on Claude Haiku 5.5 doesn't turn off the prefix check, the API's test that the conversation before a replayed thinking block is unchanged. Blocks from earlier turns are still examined. This was observed directly: an edited history sent with thinking disabled and only the beta header listed `thinking_mismatch_allowed`.

Something ahead of those blocks has changed since they were produced. Adding `block_binding` won't help, because combining it with disabled thinking is a 400 on Claude Haiku 5.5. Keep the history append-only, or remove the thinking blocks from the edited turn on.